The Box Agent, Box's AI agent, creates PowerPoint, Excel, Word and PDF files with Claude. According to Anthropic's Box case study, these files are produced inside the agent without Box needing a separate code-execution environment. The agent also generates multiple document formats from a single conversation, so the same source material can come back as a slide, a spreadsheet or a written brief.